Following a grader's progress in a Claude Managed Agents (beta) session uses the same event stream as everything else. A client that reads `sessions.events.stream` or `sessions.events.list` for `agent.*` and `session.*` events also finds the grading events there when the session has an outcome (a rubric-scored task). Three types cover it: `span.outcome_evaluation_start`, `span.outcome_evaluation_ongoing` and `span.outcome_evaluation_end`.